Olu, a backend engineer at a publishing startup, is thinking about changing how his Claude chatbot turns readers' questions into numbers for searching. He asks a colleague what has to stay consistent with the database.

The answer is the dimensions. An embedding is a list of numbers representing text, and in the March 2024 Claude Cookbook tutorial on retrieval-augmented generation (RAG) with Claude and MongoDB, the dimensions of the user query embedding need to match those set in the vector search index definition on MongoDB Atlas. The tutorial's index is defined as:

```json
{
  "fields": [{
    "numDimensions": 1536,
    "path": "embedding",
    "similarity": "cosine",
    "type": "vector"
  }]
}
```

The Python tutorial embeds both stored descriptions and queries with one `get_embedding` function that uses VoyageAI's `voyage-large-2`. Before switching, Olu should check that his query embeddings have the same size as his index's `numDimensions`.